App Attest, which authenticates iOS and macOS apps calling the Claude API from the device, requires a physical device. The Simulator can't perform it, and neither can hardware that lacks a Secure Enclave. During development in the Simulator, the app should authenticate with an API key instead. Apps use App Attest through the Claude for Foundation Models Swift package, which is in beta.